A network secret on a Claude Code cloud environment isn't attached to every request a session makes. Claude Code's own OpenTelemetry export is among the requests that never get it, so a network secret can't authenticate that export to a collector. It is therefore no workaround for the rule against storing a collector token in the environment's readable variables. A collector that requires a credential calls for configuring the whole export through server-managed settings.